The cooking app's users ask questions on their phones with flour on their hands, and the replies from Claude Opus 4.8 run too long. The developer has piled up a list of bans in the prompt ("don't ramble", "never give background"), with mixed results.

Claude Opus 4.8 sets response length by its estimate of task complexity, and a direct prompt instruction can bring that length down:

```text
Provide concise, focused responses. Skip non-essential context, and keep examples minimal.
```

If one specific kind of wordiness persists, such as over-explaining, a further instruction can target it. The list of bans is the weaker tool, though. Positive examples, which show Claude communicating at the right level of concision, tend to work better than negative examples or instructions about what not to do. For this app, that means including a sample question with a two-sentence answer of the kind the developer wants.